**Advisor tool: three cases with less to gain**

The advisor tool, in which an executor model consults a higher-intelligence advisor model mid-generation (Claude API, beta), is a weaker fit for these workloads:

- **Single-turn Q&A**, because there is nothing to plan.
- **Pure pass-through model pickers**, because users there already choose their own cost and quality tradeoff.
- **Workloads where every turn genuinely requires the advisor model's full capability.**